A law firm or legal department that wants tips on rolling out Claude internally can find them in a guide that Anthropic wrote for the profession. The same document also covers the products one by one and gives examples of customers from across the legal industry. Marked as a 32-minute read on claude.com, it carries the title "Claude for the legal industry."